Personal Finance in Claude is a beta feature that works with a user's connected bank and card accounts. Anthropic's announcement of November 5, 2026 describes several things it can do. It can add up spending across accounts, point to charges that hit twice, and point to a bill that has crept up. It can also build a spending chart or a calendar of what's due.